One objective, a conversion location, and a measurable business outcome are the three things to which a particular AI agent skill aligns a Meta Ads Manager campaign when planning it across Facebook and Instagram. Automations.app provides that skill in its Claude marketplace plugin, Meta Ads Skills - Automations.app, under the name meta-ads-campaign-planning.